**"Without programmatic access": the steps in order**

"Without programmatic access" names the manual way to install MCP tunnels on Claude Platform (research preview) with Docker Compose. It suits tunnels created without **Set up programmatic access** turned on, and local development and testing. The compose file contains no `setup` service, so you do the provisioning yourself:

1. Copy the tunnel token and domain from the Claude Console.
2. Generate a CA (certificate authority) and a server certificate.
3. Register the CA in the Console.
4. Write the proxy config.
5. Write `docker-compose.yaml`.
6. Run `docker compose up -d`.